**Does `x-api-key` work on Bedrock, or only the `Authorization` header?**

*And is the SDK configured the same way?*

For direct HTTP requests to Claude in Amazon Bedrock, either header can carry the bearer token (Amazon Bedrock API key). Choose one:

```
x-api-key: <token>
Authorization: Bearer <token>
```

The token replaces request signing, so leave out the signing parts, such as the `x-amz-security-token` header and cURL's `--aws-sigv4` and `-u` options.

The SDK takes the token differently. Set the `AWS_BEARER_TOKEN_BEDROCK` environment variable:

```bash
export AWS_BEARER_TOKEN_BEDROCK="<token>"
```